**Q: I made a service account for Claude Tag in Datadog without trouble, but I can't find the equivalent in Linear. What am I missing?**

Nothing is missing: the two tools call for different patterns when you create Claude's dedicated identity for a Claude Tag connector.

For SaaS tools with native service accounts, such as Datadog, Snowflake and Sentry, create a service account in that tool's admin, scope it to the project or to a read-only role, and connect its API key.

For SaaS tools without service accounts, such as Linear and Asana, create a dedicated user seat for the agent. Then connect a personal access token from that seat, and not one from your own login.